**Design note: writing reference answers for an LLM-judged RAG evaluation**

A retrieval augmented generation (RAG) system can be graded by a judge model that compares each generated answer with a reference. The Claude Cookbook RAG guide of July 2, 2024 did this with Claude 3.5 Sonnet judging answers from Claude 3 Haiku. Its verdicts pair a written explanation with `true` or `false`:

```xml
<content>
<explanation>...</explanation>
<is_correct>false</is_correct>
</content>
```

The key points in a reference set the bar. Claude 3.5 Sonnet failed answers that missed or replaced a key point, including one that got only one of two expected methods right. It passed an answer with extra, unverified material when that material did not conflict with the reference and the essentials were captured. A reference should therefore state every point that an answer must contain.

Two references from the evaluation set each held a pair of such points.

The first concerned API keys in the Anthropic Python and TypeScript SDKs. A key can be passed as a parameter when a new Anthropic client is created, and when none is given explicitly, the SDK uses the `ANTHROPIC_API_KEY` environment variable. The generated answer covered both and added code examples, and it passed.

The second concerned training. Claude's underlying pretrained model does not inherently answer questions or follow instructions well, and the version served through the API gained helpfulness and capability from fine-tuning and RLHF (reinforcement learning from human feedback). The generated answer made both points, added details about biases and capabilities, and also passed.